A test lead on a software team already works with several SmartBear products, among them Zephyr and BugSnag. She also uses Claude, and she wants to know whether an AI assistant can be connected to those products so that she has one route to them instead of several.

The Claude marketplace lists a plugin for this purpose, called SmartBear MCP. Its listing describes it as an "MCP server for AI access to SmartBear tools," where an MCP server is the piece that gives the AI access to those tools. The tools it names include BugSnag, PactFlow, QMetry, Reflect, Swagger, Zephyr and QTM4J, so both products that her team relies on are covered.

To set it up, she opens the SmartBear MCP page at claude.com/marketplace/plugins/smartbear-mcp and selects "Add to Claude," which opens in a new tab.